Neither erasing a session nor getting a deleted one back is something a Claude Enterprise compliance tool can do with these calls. Deletion of a remote session happens elsewhere, for instance when the chat it was started from is deleted, and from then on the session is not returned and its transcript is unrecoverable through the Compliance API. The calls in question are the local and remote session endpoints, which only read data.